**Initializer session: three items before any real work**

The initializer session opens the multisession software development pattern, a way of using Claude's memory tool on software projects that stretch over several agent sessions. Before substantive work begins, it sets up memory files holding three things:

* a progress log that tracks what has been done and what comes next
* a feature checklist that defines the scope of work
* a reference to any startup or initialization script the project needs

The files are created deliberately at the outset, replacing the habit of writing them ad hoc as work goes along.